**Measuring a prompt instead of rewriting it**

Sometimes the open question about a Claude API prompt is not how to word it but whether it is effective. Writing techniques do not answer that, since they address how a prompt is composed. What answers it is automated testing that measures how the prompt performs. This measurement work is known as prompt evaluation, and its focus on results is what separates it from prompt engineering, the toolkit for crafting prompts.